# Exercise: grade five responses from a browser executor

An executor is the code in your application that performs calls from Claude's browser use tool (`browser_toolset_20260801`) and returns each `tool_result`. Decide whether each behavior below follows the tool's contract, then compare with the answers.

1. A `zoom` call succeeds and is answered with the text "Zoomed in." and no other block.
2. A `hover` call is answered with a short text acknowledgment and a screenshot taken afterward.
3. A `list_tabs` call is answered with a `browser_state` block and a screenshot.
4. A `left_click` result includes a content block whose type is not `text`, `image`, or `browser_state`.
5. A `left_click` arrives with `x` beyond the viewport's width, and the executor dispatches it unchecked, assuming the API screened it.

**Answers**

1. Wrong. `zoom` and `screenshot` are the two members that must return an `image` block.
2. Correct. `hover` belongs to the large group that replies with `text`, meaning either output or an acknowledgment such as `Clicked element ref_2.` The added `image` is permitted, and it shows Claude the outcome with no separate `screenshot` call.
3. Wrong. The optional image is allowed everywhere except tab management. `new_tab`, `list_tabs`, `switch_tab`, and `close_tab` each return exactly one `browser_state` block.
4. Wrong. Those three block types are the complete list for a member result.
5. Wrong. Input bounds and output conventions are stated to Claude, and the Claude API doesn't enforce them. Checking coordinates against the viewport, validating other inputs, and applying the conventions are all jobs for the executor.